Law students do not all want the same amount of detail in a case brief. For one student a single line giving the rule and the cite is enough, while another wants the case treated in full. To fit both, Claude is directed to read the brief preferences saved in `~/.claude/plugins/config/claude-for-legal/law-student/CLAUDE.md` and to work at whatever depth that file records. This depth calibration belongs to the `/case-brief` skill of the law-student plugin, which Anthropic publishes in its claude-for-legal repository on GitHub.